**Model-controlled tools in the Model Context Protocol (MCP)**

Tools are one of the three building blocks that an MCP server offers, alongside resources and prompts. A tool is a function that the server runs, such as searching flights or sending a message. MCP calls tools model-controlled because the model decides when a tool should be called. The model does not contact the server itself: the AI application sends the call to the MCP server. Although the model makes the decision, MCP emphasizes human oversight of tool use, and applications can add mechanisms that keep users in control.